**Q: Go SDK, Claude Managed Agents. Which field controls whether the agent can write and launch multi-agent programs?**

That capability is called dynamic workflows, the Claude Managed Agents beta feature that lets an agent write workflows (programs that run many agents and combine their results) and start runs of them. The setting that turns it on or off lives in the agent's multiagent configuration. In Go, look for `Workflows` inside the agent's `Multiagent` block. The C# SDK uses the same capitalized names, `Workflows` in `Multiagent`. Outside those two SDKs the names are lowercase, so you'll see the `workflows` setting in the agent's `multiagent` block.